**Q: I handle capacity planning. What do I need to know about limits before we adopt Claude Sonnet 5.6 on the Claude API?**

Three things:

1. **Shared rate limits.** On the Claude API, Claude Sonnet 5.6 shares its rate limits with Claude Sonnet 5.5, including any custom limits. Plan the two models' traffic together instead of treating the new model as extra headroom.
2. **A separate ramp limit.** Claude Sonnet 5.6 has its own ramp limit, so move heavy traffic to it gradually, even when that traffic comes from Claude Sonnet 5.5.
3. **No Priority Tier.** Claude Sonnet 5.6 doesn't support Priority Tier. If your organization holds a Priority Tier commitment, plan capacity for this model without it.